Marcus has finished his file of test questions and wants to run them against his tool server, but his laptop has nothing installed for it yet.

Anthropic's mcp-builder skill provides an evaluation harness, the script `scripts/evaluation.py`, which tests an MCP server against an evaluation file. Setup takes two steps. The first installs the dependencies:

```bash
pip install -r scripts/requirements.txt
```

They can also be installed manually:

```bash
pip install anthropic mcp
```

The second step sets the API key as an environment variable, with the placeholder replaced by a real key:

```bash
export ANTHROPIC_API_KEY=your_api_key_here
```

With the packages installed and the key set, Marcus can point the harness at his server and his evaluation file.